An engineer maintains three products for a sailing federation, and all three stumble on Claude account login tokens. Sign in with Claude (beta) signs ID tokens with ES256 until an app is switched, and it has three ordered remedies for an algorithm mismatch or a missing library. The first one that fits is the one to use.

1. The regatta-entry site's library expects RS256 but can verify ES256, so the engineer sets that library to ES256.
2. The results portal's service can't verify ES256, so the engineer switches that app to RS256 in the Claude Console.
3. The scoring tool has no library that selects the signing key, so the engineer verifies the signature directly.

For each product, the engineer starts at the first remedy and moves down only when it doesn't apply.